# Questions and Answers: Disclosure Conflicts and Clause Replacement in /vendor-ai-review

These answers concern the `/vendor-ai-review` skill in the ai-governance-legal plugin, found in the anthropics/claude-for-legal repository, which checks vendor AI terms against a company's AI policy and drafts redlines (proposed contract edits).

**Can a vendor's confidentiality clause collide with company policy?**
It can. The skill lists, as a common conflict, a policy that requires disclosure to affected parties alongside vendor terms that place a confidentiality obligation on AI system capabilities, where that obligation would prevent the disclosure.

**Can the vendor itself be the conflict, whatever its terms say?**
Yes. Another common conflict arises when the company's approved vendor list does not include the vendor, or when its blocklist does.

**If a clause such as the confidentiality obligation needs editing, may Claude redraft all of it?**
Only in one circumstance. Whole-clause replacement is reserved for cases in which the counterparty's text is so distant from the team's position that surgical edits, such as striking a word or inserting a phrase, would be harder to read than a fresh draft.

**What must accompany a full replacement?**
The transmittal should say openly that the clause was replaced. The skill offers this model: "We've replaced §8.2 rather than marking it up because the changes were extensive. Happy to walk you through the delta."

**What if it is unclear whether to mark up or replace?**
The skill settles the question with "When in doubt, smaller." Its reasoning concerns the client's confidence. A narrow redline gives the client reason to trust that the reviewer read with care, and a wholesale replacement raises the doubt of whether the reviewer read at all.